**Priority Tier and Claude Sonnet 5.6**

Priority Tier isn't supported on Claude Sonnet 5.6 (`claude-sonnet-5-6`). This matters to developers who have a Priority Tier commitment and are migrating Messages API code from Claude Sonnet 4.6, Claude Sonnet 4.5, Claude Sonnet 4 or Claude Haiku 4.5. They need to plan their capacity for Claude Sonnet 5.6 without it.